Where do mid-run tool changes land in the conversation of an Anthropic Python SDK tool runner? Those made during one message's handling are grouped, in order, into a single `role: "system"` message placed directly after the turn's tool results. Those made before the loop starts come after the initial messages. A `pause_turn` delays them by one request, since the paused turn is returned unchanged first. If the run finishes with changes pending, they never go out. These rules govern `runner.add_tools()` and `runner.remove_tools()` under the `inline-tools-2026-09-15` beta.